**Q: Can I type my prompt straight into a `claude-cli://` link, spaces and commas and all?**

No. In a Claude Code deep link, the `claude-cli://` URL that opens a terminal session, the prompt is part of the URL itself. It travels in the `q` parameter and must be URL-encoded. To get the encoded value, pass your prompt text through `encodeURIComponent` in a browser console, or use any URL encoder:

```javascript
encodeURIComponent("review open PRs")
```

That produces `review%20open%20PRs`, which goes into the link:

```text
claude-cli://open?repo=acme/payments&q=review%20open%20PRs
```

Claude Code decodes the value and places the readable text in the prompt box. Line breaks in a multi-line prompt are written as `%0A`, and `q` holds a maximum of 5,000 characters.